**Can I point an Anthropic organization webhook at `https://203.0.113.10:8443/hook`?**

No, that address breaks two rules. The `url` of an organization webhook endpoint (beta, Claude API, managed under `/v1/organizations/webhooks`) has to use HTTPS on port 443, and its host has to be a public domain name. IP addresses aren't allowed. A value in this form qualifies:

```json
{ "url": "https://example.com/anthropic-webhooks" }
```

There is also a uniqueness rule: within one organization, no two enabled organization webhook endpoints may use the same URL. If you want a second enabled endpoint, give it a different URL.